# Troubleshooting: "Unexpected key(s) in SKILL.md frontmatter"

**Symptom.** A skill that runs correctly in Claude Code is rejected when you upload or package it, with a message like this:

```
Unexpected key(s) in SKILL.md frontmatter: argument-hint. Allowed properties are: allowed-tools, compatibility, description, license, metadata, name
```

**Where it happens.** Three distribution paths enforce this check: skill uploads to claude.ai, the Skills API, and packaging with `package_skill.py` from the anthropics/skills repository. You can also reach it indirectly. Enabling a personal skill for your claude.ai account, for example so that it is available in Cowork, cloud sessions and scheduled tasks, is an upload to claude.ai, and it is validated by the same rules.

**Cause.** Frontmatter is the YAML block of settings at the top of `SKILL.md`. These paths accept only the six fields of the Agent Skills open standard: `name`, `description`, `license`, `compatibility`, `metadata` and `allowed-tools`. A field from outside that list, such as Claude Code's `argument-hint`, is not skipped silently. It stops the upload or packaging with a hard error.

**Fix.** Delete every field that isn't one of the six. This frontmatter fails:

```yaml
---
name: fix-issue
description: Fix a reported issue
argument-hint: "[issue-number]"
---
```

This version avoids the unexpected-key error:

```yaml
---
name: fix-issue
description: Fix a reported issue
---
```

The trimmed file needs no separate copy for local use, because Claude Code accepts all six spec fields and loads spec-conforming frontmatter unchanged.

**If a different validation error remains.** Limiting the fields resolves only the unexpected-key error. Anything else these paths check is defined by the Agent Skills spec at agentskills.io and by the Skills API requirements.